**We're scoping an automated job that rolls plugins out to each team's Slack through Claude Tag Bundles. Once the API key has the right scopes, nothing else can block it, right?**

Scopes aren't the only gate. In the beta Claude Tag API (Claude Enterprise only), some organizations can't add plugins to a Bundle, which is the object that gives Claude tools in the Slack channels and workspaces it's attached to. The group to check is organizations with restricted changes, which includes those that store data outside the US.

Find out whether yours is one of them before you build the job. Each update replaces the Bundle's entire plugin list, so a job that leaves out an ID removes that plugin, and an organization with restricted changes might be unable to add any removed plugin back.